`stream.toReadableStream()` in the Claude TypeScript SDK forwards every event of a message stream, including thinking and tool calls. A server that relays a stream this way therefore delivers all of that content to the browser along with the text. If users shouldn't see thinking or tool calls, the server should send only the text.

```typescript
// forwards all events: text, thinking and tool calls
return new Response(stream.toReadableStream());
```